**Config for `compactBeforeNextTurn()` (Anthropic TypeScript SDK)**

`runner.compactBeforeNextTurn()` on the beta tool runner accepts a config object of the same shape as the `compaction` param of `messages.create()`. One use is supplying your own summarization instructions, which guide the summary that replaces the message history. If you call the method a second time before the compaction has run, the new call replaces the pending compaction. The runner must have `betas: ['compact-2026-09-04']`.

```ts
runner.compactBeforeNextTurn({ type: 'summarize', instructions: 'Keep the page URLs found so far.' });
```